A production AI security server for Inference hooks, the HTTPS service that returns allow or deny verdicts for a Claude Enterprise organization, involves four design choices on top of the wire protocol. It deduplicates on the `webhook-id` header. It stores each verdict with its `reference_id` so that Activity Feed denials can be joined to internal records. Where only transcript capture is wanted, it runs as an always-allow archive. It writes `deny_reason` for the end user, who sees that text when blocked.